Rohan's custom fetch script for Claude Code cloud sessions sometimes receives a commit SHA or a tag, which leaves git on no branch at all. He has started adding logic to invent a temporary branch name so the session has somewhere to work.

He can drop that logic. His script is the `checkout` lifecycle hook, which runs in place of the runner's built-in clone and fetch in a Claude Code self-hosted environment (public beta on Team and Enterprise plans). Its obligation is to leave a working tree at `CLAUDE_RUNNER_CHECKOUT_PATH`, checked out at the requested revision, which arrives in `CLAUDE_RUNNER_REPO_REF` and is empty for the default branch. A detached HEAD, where git points at a commit rather than a branch, works, because the runner creates the session's working branch on top.